**A few developers only ever use Claude Code in VS Code, and the official Anthropic plugin marketplace never got registered for them even though our allowlist permits it. What's the fix?**

There are two ways. The first is to add the marketplace to `extraKnownMarketplaces`, the key that registers missing marketplaces, in the same `managed-settings.json` that holds your `strictKnownMarketplaces` allowlist. Claude Code then registers it automatically. The second is to run this command on the affected machine:

```
claude plugin marketplace add anthropics/claude-plugins-official
```

Either remedy also covers the other machines that automatic registration commonly misses: non-interactive environments that ran before the first interactive terminal session, and machines that earlier ran an interactive terminal session under a policy blocking the marketplace.